**Recording gallery view in a Zoom meeting on Windows**

Capturing gallery view in place of the active speaker requires changing the view before the local recording begins, says the Zoom plugin's Meeting SDK guide for Windows in Anthropic's knowledge-work-plugins repository. The app first obtains an `IMeetingUIController` by calling `GetUIController()` on the meeting service. On that controller, `SwitchToActiveSpeaker()` selects active speaker view, and the method for gallery view is `SwitchToVideoWall()`.

```cpp
IMeetingUIController* uiController = g_meetingService->GetUIController();
if (uiController) {
    SDKError err = uiController->SwitchToVideoWall();
}
```